An Owner at a film post-production house wants to explore connecting a prompt-approval server to Claude, but she hesitates. Editors are on a deadline, and she fears that the first switch she flips will start holding their messages.

That first switch is safe to turn on. The feature is Inference hooks, available to Claude Enterprise organizations, which holds prompts and tool calls for an AI security server's allow or deny verdict. In claude.ai, she opens **Organization settings**, goes to **Data and privacy**, finds the **Inference hooks** section, and turns on **Allow for your organization**. This unlocks the Inference hooks settings page and always forces **Enforce verdicts** off, so inspection never begins by itself. The same holds for a configuration that once had enforcement on: it stays uninspected until someone turns **Enforce verdicts** back on.